**How to replace a document stored with the Claude Files API**

Suppose a support assistant answers questions from a product manual that you uploaded once and now reference by `file_id`. The manual gets a new edition. The Files API has no edit or rename operation: after upload, a file's content and name are fixed. Replacing it takes these steps.

1. **Check the size.** A single file may be at most 500 MB, and an organization's files together may take up 1 TB.
2. **Upload the new edition in the right workspace.** Send it with `POST /v1/files`. A file is scoped to the workspace where it was uploaded, and any request in that workspace can reference it.
3. **Switch your application to the new ID.** Keep the ID in your own configuration. Because every request in the workspace can reach the workspace's files, an application should never take a file ID from an untrusted source.
4. **Delete the old edition.** Use `DELETE /v1/files/{file_id}`, or the Python SDK:

```python
client.files.delete(file_id)
```

Leave step 4 until the new file is working, since a deleted file cannot be recovered. The old manual would otherwise stay in storage until someone deletes it or, if it was uploaded with an expiration, until it reaches its `expires_at` timestamp.

Deletion is not instantaneous everywhere. The file stops being accessible through the API shortly afterward, though it may persist in Messages API calls that are already active and in their associated tool uses. Files that users delete are removed in accordance with Anthropic's data retention policy.